**Establishing who the recipient is and how large it is**

To pin down a cease-and-desist recipient's identity, USPTO/EUIPO ownership records, state Secretary of State searches and any public company filings supply the exact corporate name, formation state or country, registered agent and `d/b/a` aliases; unconfirmed sourcing gets an `[SME VERIFY]` tag. LinkedIn headcount, press, Crunchbase and SEC filings supply approximate headcount, revenue band, funding and parent company, with an honest flag where size stays unknown. These are the first two counterparty diligence items in the `/ip-legal:cease-desist` skill of Anthropic's claude-for-legal repository.